**Which Anthropic account a failed bucket check concerns**

Some bucket verification failures for Claude on Google Cloud's Agent Platform concern one of the accounts through which Anthropic reaches the end customer's Cloud Storage bucket. Five kinds of access are currently defined for them: `ingest`, `read`, `maintenance`, `media_erasure` and `verify`, with more possible later. The Claude API reports the kind in the `role` field of the failed check, inside a region's `failed_checks` in the Google-managed data controls (beta). A `null` there means that the check was not about any of those accounts.